A contractor copies working Go code from one client's legal-drafting tool into another client's project, and the compiler answers `unknown field`. Both projects use v2 of the Claude Go SDK with Claude Managed Agents (beta), but they pin different v2 releases.

The latest version drops a stray `s` from six beta union field names, while older v2 versions keep it:

| Older v2 | Latest |
| --- | --- |
| `OfBetaManagedAgentsAgents` | `OfBetaManagedAgentsAgent` |
| `OfBetaManagedAgentsAdvisors` | `OfBetaManagedAgentsAdvisor` |
| `OfBetaManagedAgentsMultiagentSelfs` | `OfBetaManagedAgentsMultiagentSelf` |
| `OfBetaManagedAgentsAgentWithOverridess` | `OfBetaManagedAgentsAgentWithOverrides` |
| `OfBetaManagedAgentsModelConfigsEffortBetaManagedAgentsEffortLevel` | `OfBetaManagedAgentsModelConfigEffortBetaManagedAgentsEffortLevel` |
| `OfContainers` | `OfContainer` |

Constructors named after the first two fields lose the `s` too, and the remaining four have no constructor in v2. The `OfContainer` rename covers the beta unions only: `MessageCreateParamsContainerUnion` retains `OfContainers`. Whenever Go calls one of these names `undefined` or an `unknown field`, switching to the other spelling is the thing to try.